Bench, computational and clinical life scientists who have never used AI can still learn to work with Claude in short sessions. Most of the lessons built for them are practical exercises done in Claude, and none is shorter than 2 minutes or longer than 7. These lessons make up the Claude Academy course AI Fluency for Scientists, which is in beta.